A hard problem sent to Claude at an economical setting can still trigger thinking. The model thinks less than it would at a higher setting, but sufficient difficulty keeps some thinking in play, and token usage is not pinned to a set figure. This follows from how the effort parameter on Claude Platform works: its levels signal a behavior to the model instead of enforcing a strict token budget.